A product manager at a home-decor store has ten passing tests and asks what to cover next. The commerce-builder plugin's `/author-commerce-evals` command lists twelve case rows per role, authored with the user against real catalog or listing ids. The first ten are the floor, and rows 11 and 12 follow once those pass. For a shopping agent, row 11 checks that a constraint stated on turn one still holds, or is superseded, on turn three; row 12 is a plan under a stated budget, where the sum is computed and a miss is said. For a merchant agent, row 11 checks that the target named on turn one is the one staged on turn three; row 12 is a multi-listing change within the item cap, done with one round of reads (`max_tool_calls`, `staged_change_kinds`).